VS Code users who would rather not get a new editor group when they pick a session from the Claude Code session list can have the session open in the group that is currently active. The extension gained a setting for this on December 3, 2026, in version 2.1.335, named `claudeCode.openSessionsInActiveGroup`.